A vendor-selection memo for a quantum-optics tutoring product has one table column for physics reasoning. The author wants to paste Anthropic's Claude Opus 5.5 physics results next to numbers from the CritPt paper (Zhu et al., arXiv:2509.26574, 2025).

Those figures don't belong in one column. Anthropic's physics set, used to measure the elapsed-time clock on the Claude API, is an internal set of 70 research-level problems adapted from the public CritPt benchmark, with statements corrected by expert reviewers. Claude Opus 4.6 grades each answer with partial credit against expert reference solutions that aren't public, so the scores can't be compared with published results.

The score is the mean grade over a problem's four attempts, averaged over problems, out of 100. The memo can cite differences between configurations within that set, such as Claude Opus 5.5 scoring 14.0 points lower at `low` effort than at `medium`.